**`thread_not_found` while continuing an unfinished turn**

Consider a conversation on a Claude message thread whose last turn is unfinished and has no usable resumption token. Adding only a `user` message can be done on the thread. Any other recovery requires a new create request that holds the full conversation, and so does a `thread_not_found` reply to the request that added the message. Message threads are one special case with dedicated rules, and the Message Batches API is another, in Resumable Messages, the beta feature for resuming a turn (header `resumption-2026-10-08`).